Professor Adeyemi has built two teaching skills. One sets out the elements of promissory estoppel; the other lists specific procedural deadlines. Since the underlying doctrine seldom shifts, she would like to mark both as slow to change.

The freshness guide for the legal-builder-hub plugin in Anthropic's claude-for-legal repository says `freshness_category: stable`, a label in `SKILL.md` frontmatter, should be used rarely. It suits a skill bundling the text of a doctrine, such as the elements of promissory estoppel, or the structure of a framework, such as the shape of the FRCP discovery timeline. Her first skill qualifies.

Her second does not. A skill bundling specific rule text, thresholds, forms or procedural deadlines is not stable even if the underlying doctrine is, because the bundled artifact is the thing that goes stale. The guide's rule for close cases is "If in doubt: not stable."